A recurring calendar entry sits on the shared schedule of a team that sells Claude-written crop reports to farm cooperatives: "Redo safeguards setup, first Monday of every month." The developer who created it guessed that the terms, the bucket, and the workspaces would have to be arranged again at regular intervals.

The entry can be deleted. A company that serves Claude to its own customers completes the organization setup for Enterprise Frontier Safeguards (EFS) once. That setup covers the terms, the bucket, and the workspaces, and the EFS guide "Set up your organization" describes it.

One separate piece of work may still come up. If the team wants EFS for its own staff's use of Claude, that happens in an internal organization, a distinct organization for employees, where EFS is set up in a new workspace under the same EFS terms. EFS is currently in beta.